**Q: If I bring an agent over unchanged from hosted Claude Managed Agents to a self-hosted server, it behaves the same on the web, correct?**

Only after one server-side change. A self-hosted server starts with `web_search` and `web_fetch` turned off, so a moved agent has no web access until the operator enables web tools. Check first that your inference provider supports them and that any model gateway forwards both definitions unchanged. Then add this to the settings file and apply the change:

```yaml
web_tools:
  enabled: true
```

From then on, the agent's own web search and web fetch restrictions determine what it may read, just as they did on the hosted service. Session text can leave through queries and fetched URLs once the tools are on.